**I picked `claude-opus-5-6` as the advisor for my Claude Managed Agents agent, and all my client gets for the advice is `[{"type": "redacted"}]`. Did something break? Is my agent getting nothing?**

Nothing is broken, and your agent does get the advice. Claude Opus 5.6 (`claude-opus-5-6`) is the default choice for a Managed Agents advisor, the model that the session's primary thread consults mid-turn for guidance. It is also a redacted advisor. With a redacted advisor, the agent reads the advice on the server side, while your client receives only `[{"type": "redacted"}]` as the message content. What you are seeing is the expected result for that model in Managed Agents (beta), so a client built around Claude Opus 5.6 as advisor should not expect readable advice text.